A home-inspection app sends the same report template to Claude every time. After the developer tried Claude Mythos Preview (`claude-mythos-preview`) in place of Claude Sonnet 4.6, identical reports registered noticeably more tokens, and she went looking for a bug that duplicated text.

The tokenizer explains the rise. Tokens are the pieces of text that a model processes, and the tokenizer determines how text is split into them. Claude 4.7 and later models and Claude Mythos Preview use a newer tokenizer that produces approximately 30 percent more tokens for the same text than earlier models. A report of 10,000 tokens on Claude Sonnet 4.6 would come to roughly 13,000.

That percentage is approximate, since counts also depend on language and type of content. To see what a request uses, she should count it with Token counting and the ID of the specific model.